# Code review: adding an age judgment to the Claude Cookbook moderation engine

**Change under review.** In a Python project based on the Claude Cookbook content policy enforcement guide, a patch makes `engine.py` call a model during evaluation to decide the synthetic clause "Alcohol creatives must not depict anyone who appears to be under 25."

**Comment 1: keep the engine pure.** The engine is about 200 lines and is a pure function of `(rules, fields, context)`, with no model call and no I/O. That property lets a compliance team unit-test it and guarantees that two identical pieces of content cannot get different verdicts. A model call inside it removes both benefits.

**Comment 2: follow the compiler's order.** For each clause the compiler first tries an operator on an existing field, then a derived judged field, then `uncompilable`. No schema field covers "under 25", and the clause needs no external data in the way a gaming-license registry lookup would, so the second option fits.

**Comment 3: use an LLM assertion.** This is a `derived_fields` entry with a nullable boolean `type`, a `judge` instruction worded as a precise yes/no question, and `source_policy`:

```json
"depicted_person_apparent_under_25": {
  "type": ["boolean", "null"],
  "judge": "True if any person depicted appears to be under 25. Null if no people or indeterminate.",
  "source_policy": "1.1"
}
```

The judgment gets answered in the single extraction call that reads the content into all the other fields. By evaluation time it is an ordinary value, and a null still routes to review.

**Comment 4: add the gate.** Reference the new field together with its precondition:

```json
{"all": [
  {"field": "people_depicted", "op": "eq", "value": true},
  {"field": "depicted_person_apparent_under_25", "op": "eq", "value": true}
]}
```

With `people_depicted` in front, a creative that shows nobody evaluates clear, and landscape shots stay out of the review queue.